**When a custom command replaces a skill that ships with Claude Code**

A team that writes its own review command might save it as `.claude/commands/code-review.md`, a custom command file that creates `/code-review`. Claude Code already includes a skill by that name, so the team's command shadows the bundled one. Anyone inspecting the init message in a Claude Agent SDK session sees a single entry for the name in `slash_commands`. The same shadowing happens with a `.claude/commands/` file named after `verify`, another skill that Claude Code bundles alongside `code-review`.